**Policy review: a draft standard for local MCP servers**

A platform team submitted this draft for Model Context Protocol (MCP) servers on managed laptops:

> 1. Patching and containment of servers are handled by MCP itself.
> 2. We publish an allowlist of approved servers with acceptance criteria.
> 3. After an incident, we infer a server's actions from its permissions.

**Clause 1: remove it.** The protocol cannot inventory, patch or contain processes on machines it does not manage. A local MCP server is ordinary user-installed software, a new package type under the endpoint and software governance that IT, security and platform administrators already own.

**Clause 2: keep it.** It matches the first item of the fleet checklist.

**Clause 3: rewrite it.** Permissions show what a server could do, not what it did. Where the tooling supports it, log MCP activity on managed machines: which server, which tool, and when. A review of a compromised or overreaching server can then reconstruct events instead of guessing.

**Coverage.** The fleet checklist for local MCP server security has five items, and the draft satisfies one:

| Item | Draft |
|---|---|
| Allowlist with published acceptance criteria | Present |
| Continuous inventory of MCP client configurations | Missing |
| Documented default isolation posture | Missing |
| Audit logs of MCP activity | Missing |
| Ability to block a specific server's egress and rotate its credentials across the fleet | Missing |

**Order of work.** For a team unsure where to begin, the starting pair is a fleet-wide inventory of client configurations and a short allowlist. Add the inventory first, and state that anything outside both is treated as unapproved software.